Choosing **Dismiss session** affects the whole workspace, not just your own view. In self-hosted Claude Managed Agents, this administrator-only action takes away the flag that risk detection placed on a session, for everyone, unless a later review flags the session again. Once dismissed, the session isn't emailed and doesn't count toward automatic pause, the option that lets risk detection pause an agent. A dismissal can't be undone.